Booting the hospital-cafeteria menu planner takes a database, two queues and a seeded test account, and its developer only wants to know how long one kind of Claude API request takes. Standing up the whole stack for one timing feels wasteful.

The claude-api skill ships a probe script for this job at `shared/latency-optimization/latency_probe.py`. It times a single request shape without the application having to run, and the measuring reference of the skill's `latency-optimize` workflow explains how to run it.

The workflow's ground rules still apply to any timing. Nothing billed runs without the user's yes. A current setup and a changed one are timed in the same run from the same client, because latency varies with traffic load and time of day. Without an eval, timings are labeled "quality not checked".